**Any write scope that reads as well?**

Just one. Among the write and delete scopes for Enterprise Admin API keys, `write:ip_allowlist` is the only one that covers reading. It lets a key read and replace your organization's IP allowlist, so adding `read:ip_allowlist` to the same key isn't necessary. Use `read:ip_allowlist` for a key that should view the list without being able to replace it. The IP allowlist endpoints are in beta.

Don't carry the pattern over to other scopes. `write:members`, `write:plugins`, `write:spend_limits`, and the rest leave read endpoints uncovered, so each needs its read scope selected too when the key has to read.